**Our biggest Slack channel gets "Couldn't check this channel just now" over and over, and retrying isn't helping. What can an admin do?**

When one channel hits this repeatedly, Claude Tag's Slack membership check, part of its check for guests, may be failing because the channel is unusually large.

Setting **How should Claude work in channels with guests** to **Full access** on that channel's page at `claude.ai/admin-settings/claude-tag` usually stops the message. It works because Claude then skips the guest check in every channel that scope covers. Weigh what **Full access** exposes first: in a channel with guests, Claude replies with the scope's full access. Only an organization Owner can choose this value.